People seeking help with housing, rent, food or childcare were the intended users of a tool Mid-Ohio Food Collective had not yet piloted when Anthropic's case study appeared; scoping for a central Ohio trial was under way. It would point them to resources in their language, explain program requirements, and coordinate care with partners using 211 and housing data connections. Paperwork support for SNAP, Medicaid, housing and utility assistance remained unproven, pending building, testing and validation alongside the agencies to judge whether it works and fits. The tool is an assistant for the FreshTrak mobile app, based on the Claude Developer Platform.